The fixed fields of a hand-written message thread (beta, Messages API) are repeated on every continue request, the request that sends only new messages. `model`, `max_tokens` and the top-level `cache_control` appear again with the values that the create request used. `system` and `tools` get the opposite treatment and are left out.

```python
# create used: model="claude-opus-5-6", max_tokens=16000, cache_control={"type": "ephemeral"}
client.beta.messages.create(
    model="claude-opus-5-6", max_tokens=16000, cache_control={"type": "ephemeral"},
    messages=new_messages,
    thread={"type": "continue", "previous_message_id": previous_id},
    betas=["message-threads-2026-08-12"],
)
```